"It only does knitting" is how a craft startup describes its Claude assistant. Knitters ask about gauge, yarn substitutions or a confusing pattern in any phrasing they choose, and the app displays Claude's reply unchanged. The founders expect the small topic to put them in the restricted category.

Subject breadth isn't the test. Before serving end customers with Enterprise Frontier Safeguards (EFS), or zero data retention (ZDR) on certain models, an offering is classified by whether instructions and output are open-ended. An assistant that covers only one field, such as legal research, is still promptable if end customers can ask in their own words and get Claude's answers as written. The knitting assistant meets both conditions.

Being promptable means each end customer has to be eligible when first served with EFS, and the same holds for ZDR. Becoming non-promptable would take a limit on instructions or output that the product enforces.